**Publishing a report that was slightly too large**

A marine biologist asks Claude Code to turn her survey results into an interactive page with embedded photos and charts. The finished page is 28 MiB. In the autumn she trimmed a similar report, shrinking images until it fit under 23 MiB, and she expects to repeat that chore.

This time the page fits as it is. The Artifact tool, which publishes pages and files from Claude Code, had its limit raised in version 2.1.352 (December 17, 2026) to 32 MiB, up from 23 MiB. She can ask Claude to publish the 28 MiB page directly. A page or file over 32 MiB still exceeds the limit and needs trimming. She can confirm her installed version with `claude --version`.